**Briefing: deletion of Claude Tag sessions for Enterprise organizations**

On December 4, 2026, Anthropic's Claude changelog announced that Enterprise organizations can now delete sessions in Claude Tag. Deletion covers the session's transcript as well as the session itself, and Anthropic's stated purpose is to let these organizations keep only what they need. The entry is filed under the Claude Tag product, the IT and admins department, and the Enterprise account type.

Two methods were announced, one automatic and one on demand.

The automatic method is based on inactivity. An organization sets a period of time, and sessions that stay inactive longer than that period can be deleted. The control is named "Retention period for Claude Tag sessions", and it is located in Organization settings > Data and privacy. What the setting measures is how long a session has been inactive.

The on-demand method removes one session at a time through an endpoint of the Compliance API. Anthropic described that endpoint as beta in the announcement. To remove a single Claude Tag session started in Slack, the organization sends a DELETE request to the endpoint and supplies that session's ID.

In short, the retention setting applies a time rule to sessions that have gone inactive, while the Compliance API call targets one Slack-started session that the organization picks out by its ID.